**I run a small service business and I'm nervous about an AI quoting prices to customers. Am I right that the inbox skill won't make up figures?**

Yes, that is the instruction. Anthropic's Small Business plugin has an inbox-manager skill whose drafting rules say never to write a number the owner has not already given. The rule covers prices, dates, quantities and lead times. If a customer asks for a figure and the email thread doesn't contain it, Claude has two options under the skill: leave the number for you to fill in, or write direction instead of a figure.